`sandbox.filesystem.disabled` turns off the filesystem half of the Claude Code sandbox. The sandbox isolates Bash commands from both your filesystem and your network, and this key removes the filesystem isolation while keeping the network isolation in place. Its scope is narrower than that of many sandbox keys: it can go only in user settings (`~/.claude/settings.json`) or managed settings, and not in the project file `.claude/settings.json` or the local file `.claude/settings.local.json`.